The Pine Labs One connector for Claude lets merchants manage PineAI agents, chat sessions and scheduled business reports, and its tool list includes ten entries in that area:

- `createAutonomousAgent`
- `enableAgent`
- `getAgents`
- `createChatSession`
- `getSessionMessages`
- `createSchedule`
- `deleteSchedule`
- `getScheduleCount`
- `getScheduleRuns`
- `getRunHistory`